**One retention policy, three places to reach Claude**

A developer can call Claude through the first-party Claude API at `api.anthropic.com`, through Claude Platform on AWS, or through Claude Models on Google Cloud (Anthropic managed). These three share a single data retention policy. Claude Platform on AWS follows the policy of the first-party API. The Anthropic managed Google Cloud offering does too, and Anthropic acts as the data processor there.

Two optional arrangements change how data is handled. Zero data retention (ZDR) stops customer prompts and responses from being stored at rest once the API response has been returned, except where storage is needed to comply with law or combat misuse. HIPAA readiness takes a different approach, allowing data to be retained under safeguards that protect protected health information (PHI).

ZDR has to be asked for. A Claude API customer makes the request to the Anthropic sales team at claude.com/contact-sales. A customer on Claude Platform on AWS contacts their Anthropic account representative, who can have it enabled. On Claude Models on Google Cloud (Anthropic managed), ZDR is likewise available on request.

HIPAA readiness is offered on both cloud platforms as well. Each has requirements of its own, published as HIPAA readiness on Claude Platform on AWS and as HIPAA readiness on Claude Models on Google Cloud (Anthropic managed). A team should read the set that names the platform it deploys on.